**What stays fixed and what may move under a Java integration**

An application that calls the Claude API through the Anthropic Java SDK depends on three things that evolve separately: the data the API returns, the library's own classes, and the API version that requests use. Each has its own rule.

*Returned data.* The API can start responding with an enum value that did not exist when the application was built. A Java `enum` is not trivially forward compatible, and meeting such a value could cause a runtime exception. For that reason, enum-like types such as `Model` and `AnthropicBeta` are open classes and not Java `enum` types.

*Library classes.* The SDK's classes gain fields over time. Adding a field to a data class is not backwards compatible, so the SDK does not use data classes. This spares users a breaking change every time a class grows.

*Library releases.* The package generally follows SemVer (semantic versioning) conventions, with two stated exceptions. A minor version may carry a backward-incompatible change when the change touches internals that are technically public but neither intended nor documented for external use. It may also carry one when the change is not expected to affect the vast majority of users in practice. Code that reaches into undocumented internals therefore has weaker protection than code that uses the documented surface.

*API version.* Every request to the Claude API uses an API version. With the Java SDK, that version is the one that was current when the SDK's major version was released. An application moves to a newer API version by upgrading to a new major version of the SDK. Version 3.0.0 was the first to use API version `2026-10-21`.